An operations lead at an architecture firm wants a full inventory of what Claude could do in the team's ClickUp workspace before recommending an add-on to colleagues. He needs the exact names for his notes.

The listing for the ClickUp plugin in the Claude marketplace answers this with 13 tools, the named operations that the plugin provides. In the listing's order they are:

1. getTaskById
2. addComment
3. updateTask
4. createTask
5. searchTasks
6. searchSpaces
7. getListInfo
8. updateListInfo
9. getTimeEntries
10. createTimeEntry
11. readDocument
12. updateDocumentPage
13. createDocumentOrPage

Grouped by subject, five of them concern tasks and comments, three concern spaces and lists, two concern time entries, and three concern documents. Together they back the plugin's stated purpose: searching, creating and retrieving tasks and documents, adding comments, and tracking time through natural language commands.